**Q: I've been in quality for years, and my habit with a vague finding like "surface looks wrong" is to leave it unquantified but ask whether someone can go measure it. Does the ncr-writeup skill do the same, or does it estimate a number?**

It follows your habit. The ncr-writeup skill in Anthropic's Claude for Manufacturing plugin tells Claude not to convert a subjective finding into a measured one by inventing a number for it. A subjective finding is an observation with no measurable requirement cited, and the skill has Claude record it as observed with `is_subjective: true`. The skill does tell Claude to ask whether the characteristic could be measured, on the grounds that often it can be and nobody did it.